A data analyst at a logistics company is building a training report and has been handed a list of staff learning records pulled from the Claude API. One colleague's name seems likely to turn up more than once, and before counting anything the analyst needs to know what a single record stands for: a person, a course, or something else.

The records are Academy Enrollments, returned by the List Academy Enrollments endpoint:

```
GET /v1/organizations/academy/enrollments
```

Each Academy Enrollment shows one organization member's progress in one Claude Academy course. The unit is therefore a pairing of a member and a course. A single record does not sum up everything a person has studied, and it does not describe a course across all staff. To report on an employee, the analyst reads that member's enrollments course by course; to report on a course, the analyst gathers the enrollments that concern it.